`skills`, like `tools` and `mcp_servers`, is an array field on a Claude Managed Agents agent, and an update through `POST /v1/agents/{id}` never merges it with what is stored. The array in the request becomes the whole new value. An empty array or `null` removes every entry, and leaving the field out of the request keeps the existing list. This body clears the agent's skills and MCP servers and leaves its tools alone:

```json
{"skills": [], "mcp_servers": null}
```